**For debugging prompts, I'd love to read how Claude Opus 5.6 worked through a problem. What does that request look like in C#?**

Turn on adaptive thinking (Claude chooses when and how much to think) and opt in to summarized display. With the Anthropic C# SDK:

```csharp
using Anthropic;
using Anthropic.Models.Messages;

AnthropicClient client = new();

var response = await client.Messages.Create(new MessageCreateParams
{
    Model = "claude-opus-5-6",
    MaxTokens = 16000,
    Thinking = new ThinkingConfigAdaptive { Display = Display.Summarized },
    Messages = [new UserMessageParam { Content = "Solve: 27 * 453" }],
});
```

The part that makes the reasoning readable is `Display = Display.Summarized`. It is an opt-in: on Fable 5/5.1/5.2, Mythos 5/5.1/5.2, Opus 4.7+ and Sonnet 5+, the display default is omitted, which leaves the thinking text empty. Claude Opus 5.6 falls in that group.